**Should my alert hook echo a confirmation so I know it ran?**

*My script on the SSH host notifies me when Claude finishes a turn in Claude Desktop. I was going to print "alert sent" at the end and return non-zero if sending fails. That's just good shell practice, right?*

Not for this script. An alert script used as a Claude Code hook on the SSH host should print nothing and exit with code 0. Hooks are commands that the Claude Code engine runs on the host, and the engine pays attention to what a `Stop` hook returns: its output and its exit code can keep the turn going. A printed confirmation or a failure code could therefore prolong a turn that you only meant to report as finished. Keep the script silent and have it end with exit code 0.